**A join, a filter and a sort from one plain question**

`SELECT e.name, e.hire_date FROM employees e JOIN departments d ON e.department_id = d.id WHERE d.name = 'Engineering' ORDER BY e.salary;` is the SQL that Claude wrote when asked for the names and hire dates of Engineering employees, ordered by salary. Before the query, it set out numbered steps covering the join, the key match, the filter, the selected columns and the sort. That stepwise answer came from the chain-of-thought prompt, which requests reasoning ahead of SQL, in the Claude Cookbook's "Text to SQL with Claude" guide (published September 23, 2024; the notebook's configured model is `claude-sonnet-5-5`).